Programmatic tool calling changes what ends up in a conversation on Claude Platform. Take a job that needs five functions. Ordinarily that is five roundtrips, each made of a `tool_use` block in which Claude requests a call and a `tool_result` block that carries the output back. With this approach, Claude emits one script, and that script calls all five functions from within Anthropic's code execution sandbox. The intermediate results never become part of the conversation history.